# Code review: a stop button for a TypeScript Agent SDK chat

The change under review runs a chat on streaming input, where an async generator feeds user messages into one open Agent SDK session.

```typescript
async function* userMessages(): AsyncGenerator<SDKUserMessage> {
  while (true) {
    const text = pending.shift();
    if (text === undefined) return;
    yield { type: "user", message: { role: "user", content: text }, parent_tool_use_id: null };
  }
}

for await (const message of query({ prompt: userMessages() })) {
  // show the message
}
```

**Comment 1: the generator gives up too early.** It returns whenever the `pending: string[]` array is empty. It should return only when the array is empty and a `closed` flag is true, and wait otherwise. Declare `let closed = false` and `let wake: (() => void) | null = null`, then replace the early return:

```typescript
if (text !== undefined) {
  yield { type: "user", message: { role: "user", content: text }, parent_tool_use_id: null };
} else if (closed) {
  return;
} else {
  await new Promise<void>((resolve) => (wake = resolve));
  wake = null;
}
```

`pushMessage(text)` should push onto `pending` and call `wake?.()`. `closeInput()` should set `closed = true` and call `wake?.()` too.

**Comment 2: the stop button has nothing to call.** The `Query` object that `query()` returns isn't saved. Keep it in a variable, iterate it, and interrupt through it:

```typescript
const conversation = query({ prompt: userMessages() });

async function onStopClicked(): Promise<void> {
  await conversation.interrupt();
}

for await (const message of conversation) {
  // show the message
}
```

**Comment 3: label the stopped response correctly.** An interrupted response closes with a result message whose `subtype` is `error_during_execution`. The session survives, so the user's next message is answered in it.

**Comment 4: stopping doesn't cancel unread messages.** Anything sent before the interrupt that Claude hadn't read yet is still delivered to Claude when the interrupted response ends. The interface shouldn't show those messages as discarded.